**Is re-measuring needed when coming from Claude Haiku 5.5, Sonnet 5 or Sonnet 5.5?**

Yes. Those three models tokenize text just as Claude Sonnet 5.6 does, yet a full Messages API request may not add up to the same total, because the tokens that the API adds for a system prompt and tool definitions can vary. Take several complete requests, system prompt and tools included, run them on the old model and on Claude Sonnet 5.6, and compare the token usage. The check on token counts applies to every other starting model too.